**`InMemorySessionStore` in the Claude Agent SDK**

`InMemorySessionStore` is a ready-made session store that ships with the Claude Agent SDK and is intended for development and testing. A session store is an object to which the SDK mirrors session transcripts and from which it loads them when a session is resumed. TypeScript code imports the class from `@anthropic-ai/claude-agent-sdk`, and Python code imports it from `claude_agent_sdk`. Both languages create it without arguments.

```typescript
import { InMemorySessionStore } from "@anthropic-ai/claude-agent-sdk";

const store = new InMemorySessionStore();
```

```python
from claude_agent_sdk import InMemorySessionStore

store = InMemorySessionStore()
```